The `tax-prep` skill in Anthropic's small-business plugin has Claude finish its tax deliverable with a next-steps checklist written for the accountant. Four things go on it: the missing W-9s to collect, the assumptions to verify, the open book items that could move the number, and the deadlines to hit. A short closing message to the owner follows the checklist.